**Keeping configuration user-editable under management**

Users of Claude Desktop on third-party (3P) can go on editing their local configuration on a managed device as long as the managed source (a macOS profile, Windows registry policy or Linux managed file) is limited to one category of keys, the app-behavior keys. One exception applies even then: certain keys come from the managed source alone. Adding a single key that isn't an app-behavior key changes the outcome, since the app then applies the managed configuration and disregards values written locally.